An account executive named Tomasz has just installed a plugin for researching accounts and wants to know what must be set up before his first request can work. He has linked his calendar and hopes that is enough.

A calendar alone will not do. In the Common Room plugin from the anthropics/knowledge-work-plugins repository, the primary data source for all skills and commands is the Common Room MCP server, which the plugin connects Claude to:

```
mcp.commonroom.io/mcp
```

The server is listed in the plugin's `.mcp.json` file. Two conditions apply for the plugin to function: the server must be connected, and it must be authenticated. Tomasz can open `.mcp.json` to see the listing, then confirm that both conditions hold. The calendar that he linked is an optional connector, whereas the Common Room server is required.